**Claude Tag Bundles: What They Are and How to Read Them**

Anthropic's beta organization API manages Claude Tag Bundles under the path `/v1/organizations/claude_tag/bundles`. A Bundle has a name, a description and instructions. The things it grants, namely Plugins, GitHub repositories, credentials and domains, are handled through separate endpoints below the Bundle's own path.

A Bundle begins empty. Create Bundle (`POST /v1/organizations/claude_tag/bundles`) produces one that grants nothing and is not attached to anything. An organization that already has 400 or more Bundles receives a 400 response to this request.

Two endpoints read the Bundles themselves. List Bundles (`GET /v1/organizations/claude_tag/bundles`) returns the organization's Bundles, ordered newest first by `created_at`. It leaves out any Bundle that Claude Tag manages for itself. Get Bundle (`GET /v1/organizations/claude_tag/bundles/{bundle_id}`) returns a single Bundle, but the response does not say what that Bundle grants.

Seeing the grants takes four further reads:

| Endpoint | What it returns |
|---|---|
| Get Bundle Plugins | The Bundle's Plugins |
| Get Bundle Repositories | The Bundle's repositories |
| List Bundle Credentials | The Bundle's credentials, without any secret |
| List Bundle Domains | The Bundle's domains |

Credentials can be read as a group or one at a time:

```
GET /v1/organizations/claude_tag/bundles/{bundle_id}/credentials
GET /v1/organizations/claude_tag/bundles/{bundle_id}/credentials/{credential_id}
```

The first request, List Bundle Credentials, orders its results newest first by `created_at`, as List Bundles does. The second, Get Bundle Credential, returns the one credential named in the path. Neither response contains a secret.